**System messages after tool results on Claude Opus 5.6**

A system message that comes immediately after tool results needs a little framing on Claude Opus 5.6. In that position the model might ignore the text it contains, such as a decision or a handoff note. Begin the message with a line that introduces what follows. A handoff note, for example, could be preceded by a sentence saying that the text below is a handoff note.